**On-call questions: custom tools on a Python self-hosted worker**

These answers are for engineers who run a Python SDK worker for Claude Managed Agents, which is in beta under the header `managed-agents-2026-04-01`. In a self-hosted sandbox, the worker is your own process that claims queued sessions and runs them.

**The agent called a custom tool and nothing came back. What will I see?**
The session sits `idle`, and its stop reason is `requires_action`. Check those two values first.

**What can put the session in that state?**
For a custom tool call, there are two candidates. Either the call still needs your tool confirmation, or there is no worker and no client that serves the tool.

**The agent knows about the tool. Isn't that enough?**
No. A result arrives only when some worker or client serves that tool. With nobody serving it, the session stays `idle` with `requires_action`.

**Is a queued session the same problem?**
It is a different one. A session that stays queued has not been claimed by any worker. Look at `workers_polling` and `depth` in the output of `client.beta.environments.work.stats()`, called from outside the worker host with your organization API key.

**My tool is served through a wrapped MCP server, and the server hung. How long until the agent gets something?**
A wrapped MCP server is one that your worker calls through an MCP client. If that client has no timeout, a Python worker falls back on its tool call limit. The limit fires after 325 seconds, and the call then becomes an error tool result.